**Can an unattended job run the test suite?**

Marcus maintains an open-source parser. Every Friday he runs the tests by hand, follows a release checklist his team committed to the repository as a skill, and posts the result to Slack. He wants this to happen without him.

A Claude Code cloud scheduled task fits, because each run is a full Claude Code cloud session working autonomously. The session runs shell commands, so it can execute the tests. It uses skills, including those committed to the cloned repository, so his checklist is available. It also calls any connectors he includes, such as Slack.

When Marcus creates the task, he doesn't choose a permission mode. A run can still stop at a permission prompt and wait for him. The feature is in research preview on Pro, Max, Ultra, Team, and Enterprise plans, so its behavior may change.